The callback page in the in-app OAuth flow of the Zoom plugin's Team Chat example performs the final step: it stores the token in app storage and redirects back to the app. Which storage to use depends on the setting. For a demo the example suggests localStorage in the browser, and for production it names a server session or a database. This flow authorizes users for the Zoom Team Chat API and is documented in the anthropics/knowledge-work-plugins repository.